**A budget increase that restarts nothing**

You raise or remove the budget on a Claude Managed Agents session (beta), and no work begins. This is expected when the budget pause has nothing left waiting behind it: no dynamic workflow run, no thread, and no unread notice of a run's ending. A notice may exist and still be excluded, if your interrupt is what holds it. The update does have a visible effect, which is a fresh `session.status_idle` event that no longer carries `budget_reached`.